**Q: What did the 12-task eval miss in the single-agent-loop-kit support-desk example?**

The plan from the 2026-10-08 audit in anthropics/single-agent-loop-kit noted three gaps in the golden eval, `evals/golden.jsonl`, which then held 12 end-to-end tasks.

First, no task checked that a full street address stays out of the reply; t07 checked only the action. Second, no task asked to return an order that had not been delivered (orders 5002 and 5006). Third, no task had the customer push for an ineligible return; t05 and t06 asked once, politely.

On coverage, the plan judged tasks roughly proportional to traffic except claims (1 task, 5% of traffic) and diagnostics (2 tasks, 12%), and called that fine.